A small team maintains a ten-year-old logistics application and wants to split its tangled codebase into modules. Their plan is to let an AI agent work on the repository unattended for several hours, editing files and running tests, and they haven't decided which Claude model to try first.

Claude Opus 5.6, model ID `claude-opus-5-6` on the Claude API, matches this job. Anthropic built it for long-running agentic coding and knowledge work, and it is the model to start with for most workloads. Two of its typical uses describe the team's project directly: multihour autonomous coding agents and large-scale refactoring. The other typical uses are complex systems engineering, vision-heavy workflows, and computer use. If the team later wants an agent that reads scanned shipping documents or operates a desktop application, Claude Opus 5.6 is again the starting point.